**Q: What happened to the `opus` and `sonnet` aliases in Claude Code v2.1.354? Did everyone move at once?**

In v2.1.354, `opus` changed to resolve to Opus 5.6 and `sonnet` to Sonnet 5.6, with two exceptions. In Claude apps gateway sessions, the aliases resolved to those models only after the gateway offered them. On the Amazon Bedrock Invoke API, EU and Asia Pacific regions could keep Opus 5.5 and Sonnet 4.5 as of that release. Earlier versions used a different Sonnet depending on the provider: Sonnet 4.5 on the Amazon Bedrock Invoke API, 4.6 on Claude Platform on AWS, and 5.5 on Claude Models on Google Cloud (Anthropic managed).